The `session.thread_*` webhooks in Claude Managed Agents describe threads in multiagent sessions. `session.thread_created` fires when the coordinator opens a new subagent thread, and also when the session's advisor is being consulted. `session.thread_idled` means a subagent thread is waiting for input or is paused because the session reached its budget cap. `session.thread_terminated` means a child completed its work or the thread was archived. The idled and terminated types apply to child threads only.